Hamid leads a franchise marketing team, and local branches send him their own flyers and posters. He needs to know which ones break the company's style rules and which findings he should double-check himself. His current method is a shared sheet where colleagues type comments such as "looks off?" with no order to them.

A visual asset audit in Claude Cowork, an example task that uses Claude Opus 5.5, gives him something more structured. It takes two inputs: Hamid points Claude at his assets folder and at his brand guidelines. The output is a categorized list of violations, with a confidence rating on each one. The categories group similar problems together, and the ratings can help him choose which items to inspect first during his review.